# The Runtime Environment of the Claude Code Base Action

The Claude Code Base Action, published as `anthropics/claude-code-base-action`, installs and runs Claude Code inside a GitHub Actions job. Several of its options control the environment around Claude Code rather than the task itself.

The Node.js version comes from an environment variable, `NODE_VERSION`. Values such as '18.x', '20.x' and '22.x' are accepted, and '18.x' is the default. The variable goes in the step's `env` block:

```yaml
- name: Run Claude Code with Node.js 20
  uses: anthropics/claude-code-base-action@beta
  env:
    NODE_VERSION: "20.x"
  with:
    prompt: "Your prompt here"
    anthropic_api_key: ${{ secrets.ANTHROPIC_API_KEY }}
```

A related input, `use_node_cache`, turns on Node.js dependency caching for projects that have lock files. It is `'false'` by default.

Two inputs point the action at executables of your own. `path_to_claude_code_executable` gives the path to a custom Claude Code executable; when the value is a name containing no slash, it is looked up on `PATH` only. `path_to_bun_executable` gives the path to a custom Bun executable.

Plugins have their own pair of inputs. `plugins` lists the names of Claude Code plugins to install, and `plugin_marketplaces` lists the Git URLs of plugin marketplaces to install. Both lists are newline-separated.

Finally, three switches select a cloud provider, each using OIDC authentication: `use_bedrock` for Amazon Bedrock, `use_vertex` for Google Vertex AI and `use_foundry` for Microsoft Foundry. None is active unless enabled, since each defaults to `'false'`.